**Q: So custom-connector will deploy and host the integration for us, right? That's what I told my plant manager.**

That needs correcting with your manager. The `custom-connector` skill in the Claude for Manufacturing plugin states that a Claude skill produces artifacts and does not stand up and host infrastructure. Artifacts here means things like setup instructions, a wrapper, a view definition, a Zap specification, or an export specification. The skill says it is not a deployment tool, and that scoping it as one is the most common way to get it wrong. It also says this boundary decides what "as far as it can go" means at every rung of its access ladder.